**Q: I've sat through plenty of architecture talks, and a colleague told me the Code with Claude session on trustworthy agentic workflows and a custom DSL tied its design back to company values. Is that true?**

Your colleague has it right. The claude.com description of "Making agentic workflows trustworthy and verifiable with a custom DSL" ends with the line "Architectural choices as concrete instantiations of company values." The session presented the structure of its agentic research assistant as those values put into concrete form. The architecture in question has one component that outputs a plan in a custom Turing-incomplete programming language (the DSL, or domain-specific language, of the title), another component that interprets the plan, and a "quiver" of models that executes the concrete tasks.